A file too big to arrive in a single request can only be downloaded from a Claude connector if the storage behind it serves parts. Serving parts means that, when a `GET` includes a `Range` header, the storage returns just those bytes, adds `Content-Range`, and uses status `206`. If it can't do that, it should send the complete file under status `200`, which is also the correct reply to an ordinary whole-file `GET`. These rules apply to downloads under `io.modelcontextprotocol/files`, the experimental MCP extension that Claude uses for file transfers.